An engineer at a translation service tries to attach a publisher's own storage bucket to the publisher's account on the day the contract is signed. The call comes back with a 400 error, and she starts rereading her request body for typos.

Unmet prerequisites can explain the error. The service offers Enterprise Frontier Safeguards (EFS, in beta) on Claude Models on Google Cloud (Google managed), and it sets a customer-held key or bucket on the end customer's user profile through the beta data controls API. Two things have to happen first: the publisher proves that it owns the Google Cloud project holding the key or bucket, and Anthropic approves the publisher as an end customer. Until both are done, setting the key or bucket returns 400. The account team provides the full steps and should be asked first.